An AWS access key ID and secret access key, plus a session token when the credentials are temporary, are what a custom credential provider hands to the `AnthropicBedrock` client in `@anthropic-ai/bedrock-sdk` (TypeScript and JavaScript). Providers like this are written for non-Node environments where the default AWS credential provider chain isn't available:

```js
const customCredentialProvider = async () => {
  return {
    accessKeyId: 'your-aws-access-key-id',
    secretAccessKey: 'your-aws-secret-access-key',
    sessionToken: 'your-aws-session-token',
  };
};
```

The `sessionToken` line can be dropped, since that field is optional. This shape, an async function that returns those fields, follows the interface named `AwsCredentialIdentityProvider`.